**Our team runs everything on AWS. Is there a TypeScript or JavaScript package for calling Claude through Bedrock, and how do I get it?**

Yes. The Anthropic SDK for AWS Bedrock is a library that provides convenient access to the Claude API via AWS Bedrock. It is published on npm under the name `@anthropic-ai/bedrock-sdk`, and one command adds it to your project:

```sh
npm install @anthropic-ai/bedrock-sdk
```

After installation, you import the `AnthropicBedrock` client class from that package and use it to send messages to Claude. TypeScript 4.5 or later is supported, and Node.js 18 LTS or later (non-EOL versions) is among the supported runtimes.